**Q: I saw Rula on the Claude marketplace. If someone is having a really bad night and is in crisis, is that something they should turn to?**

No. The Rula Connector is not for use in emergencies, and Rula's listing says so directly. For emotional distress or a suicidal crisis, the listing says to call or text 988. For a medical emergency, it says to call 911. Rula appears on the Claude marketplace at claude.com as a connector that can be added to Claude, and its purpose is to help a person find a mental health provider who takes their insurance. Someone in crisis should use 988 or 911, depending on the situation, instead of the connector.